`write_file` is an example of a user-defined Claude API tool that suits eager streaming, since its `contents` argument can be large. In Python it is defined like this:

```python
{
    "name": "write_file",
    "description": "Write text to a file at the given path",
    "eager_input_streaming": True,
    "input_schema": {
        "type": "object",
        "properties": {
            "path": {"type": "string"},
            "contents": {"type": "string"},
        },
        "required": ["path", "contents"],
    },
}
```

Both arguments are required strings. The `eager_input_streaming` flag makes the input stream while it is being generated. It also switches off server-side validation of that input, so the client code has to verify the arguments itself.